**When an MCP technical leader has less time for the project**

Someone with final authority over the technical direction of the Model Context Protocol (MCP) is expected to speak up, without waiting to be asked, when their availability drops, given how trusted and visible the position is. If 6 months pass in which they take no part in governance or technical decisions, the Lead Maintainers can review the situation, and a move to emeritus status may follow. This is the inactivity provision for Core Maintainers in the MCP Contributor Ladder, SEP-2148, a Final process proposal dated 2026-01-15.